# Code review: handling login failures in a `claude -p` script

This shell script runs Claude Code in non-interactive mode (`-p`) using a saved claude.ai login, and treats every OAuth message as worth a retry:

```bash
out=$(claude -p "Summarize the open TODOs" 2>&1)
if echo "$out" | grep -q "OAuth"; then
  sleep 60
  claude -p "Summarize the open TODOs"
fi
```

**Finding 1: the match is too broad.** At least three different messages contain `OAuth`, and they need different responses. The same texts appear in the Agent SDK.

**Finding 2: waiting suits only the refresh lock.** `Failed to refresh OAuth token: another Claude Code process is refreshing it or exited mid-refresh` has the structured error code `server_error` and is usually transient. A retry after a minute is appropriate, since the run uses the renewed login if another process completes the refresh first. Repeated failures call for closing other Claude Code windows and processes before retrying.

**Finding 3: an expired login needs a sign-in.** A message starting `Failed to authenticate: OAuth session expired and could not be refreshed` has the code `authentication_failed`. Someone has to run `claude` in the same environment, complete `/login`, and then rerun the command.

**Finding 4: a full disk needs cleanup.** For `Failed to refresh OAuth token: the disk that holds the Claude Code config directory (~/.claude by default), or your disk quota on it, is full. Delete files you no longer need on that disk and retry; signing in again won't help`, the script should surface the message so that space gets freed.

**Recommendation.** Narrow the retry to the lock message. If this job can't sign in interactively, authenticate it with `ANTHROPIC_API_KEY` or with a long-lived token generated by `claude setup-token`.